A tabletop-game companion app lets a game master ask for a village description, then a tavern menu, then a villain's backstory. Its developer tears everything down after each answer, assuming that a quiet assistant is a finished one.

Claude Managed Agents is built for this back-and-forth. A session, a stateful interaction with an agent, follows this lifecycle:

```
rescheduling -> running <-> idle -> terminated
```

The two-way arrow marks the pair a session alternates between. `running` means the agent is actively working. When it finishes the current task, it becomes `idle` and awaits input; a new event moves it from `idle` back to `running`.

The app can keep one session for the evening and send each request as a `user.message`. An `idle` session may also be blocked on a tool result or confirmation, or paused at its budget, so read `stop_reason` before sending.